An operations contractor, Luis, is asked to automate the removal of obsolete add-ons for a retail chain that uses Claude Enterprise. The chain's administrator asks him which kind of credential he needs so that she can issue the right one.

For the Plugins API's Delete Plugin endpoint, `DELETE /v1/organizations/plugins/{plugin_id}`, the accepted credential is an Admin API key with the `write:plugins` scope. Luis should ask for exactly that, then pass the key in the `Authorization` header:

```bash
curl https://api.anthropic.com/v1/organizations/plugins/$PLUGIN_ID \
    -X DELETE \
    -H 'anthropic-version: 2026-10-21' \
    -H "Authorization: Bearer $ANTHROPIC_API_KEY"
```

The call permanently deletes the Plugin and all of its versions, whether the organization or a member owns it, as long as it sits in a `manual` marketplace. The Plugins API is not available to Claude Platform (Claude Console) organizations or to organizations with HIPAA readiness enabled.